**Q: Does everyone pay for the Claude API the same way, or does it depend on what kind of customer you are?**

The kind of account decides it. A standard Claude API account pays with a major credit card. An enterprise customer has more room: it can arrange invoicing, and it can arrange other payment methods too. For standard accounts, buying credits and managing payment methods both happen on the Billing page in the Claude Console, at `platform.claude.com/spending/billing`. A two-person studio on a standard account would therefore use a credit card, while an enterprise customer that wants invoices would arrange them with Anthropic. All Claude API payments are made in USD.